For a workshop, Arjun wants to show students how MCP behaved before and after the 2026-07-28 revision of the Model Context Protocol. He was about to write two small demo servers by hand.

The MCP Inspector repository already ships what he needs. It includes composable test servers, each driven by a JSON config, for reproducing legacy behavior (before that revision) and modern behavior (as of that revision) locally. Arjun clones the repository, builds it, and then builds the test servers:

```bash
git clone https://github.com/modelcontextprotocol/inspector
cd inspector && npm install && npm run build
cd clients/web && npm run test-servers:build && cd ../..
```

The last command returns him to the repo root, which is where the servers are started. The configs live in `test-servers/configs/`. For a logging demo, he can compare `logging-legacy-http.json` with `logging-modern-http.json`.